A dispatcher's assistant for a tow truck fleet depends on quick answers, so it sends `speed: "fast"` to `claude-opus-4-7`. Its only developer plans a long summer break starting in mid-July 2026 and wants to know whether anything will break while she is away.

One thing was scheduled to. Fast mode for Claude Opus 4.7 was deprecated on June 25, 2026, with removal set for July 24, 2026. After removal, a request to `claude-opus-4-7` that included `speed: "fast"` would return an error, which for the dispatchers would mean no answer at all. This differed from Claude Opus 4.6, where the June 29, 2026 removal left such requests running at standard speed without an error.

The stated migration path was fast mode for Claude Opus 4.8, so she moves the assistant to that model before leaving.